Late in an on-call shift, Ingrid needs to check whether an agent conversation still accepts input without launching the whole web app. A single terminal command would settle it.

The beta Send Events endpoint of Claude Managed Agents lets her post a user message straight into a session on the Claude API. With `SESSION_ID` and `ANTHROPIC_API_KEY` set in her shell, she runs:

```bash
curl https://api.anthropic.com/v1/sessions/$SESSION_ID/events \
    -H 'Content-Type: application/json' \
    -H 'anthropic-version: 2026-10-21' \
    -H 'anthropic-beta: managed-agents-2026-04-01' \
    -H "Authorization: Bearer $ANTHROPIC_API_KEY" \
    -d '{"events": [{"content": [{"text": "Where is my order #1234?", "type": "text"}], "type": "user.message"}]}'
```

The path picks the session, the `anthropic-beta` header names the Managed Agents beta, the bearer token authenticates her, and the body holds one `user.message` event containing a text block. A 200 response lists the events that were sent in a `data` array.